Aisha is building a small dashboard that shows a pass or fail badge and a plugin count for her department's plugin collection. Her first draft marks the collection as failed whenever any warning appears.

The report from Validate Plugin Marketplace Archive, in the Plugins API for Claude Enterprise organizations, already has both values. It carries `type: "plugin_marketplace_validation_report"`. Its `valid` field is true when `marketplace.json`, the file declaring the plugins, is well-formed and a synchronization into claude.ai would skip no plugin. Warnings never turn `valid` false, so the badge should follow that field and warnings can be displayed separately.

For the count she reads `total_plugin_count`, the number of plugins `marketplace.json` declares. A 0 can also mean that the file could not be read, so she should check `manifest_error` before labelling the collection empty.